Years of writing customer help articles have left Sofia addressing the reader directly in every sentence. Now she is drafting a skill for a Claude Code plugin and has heard that this habit needs to go.

Plugin-dev's skill-development skill says not to use second person anywhere in a skill. Lines built on "You should", "You need to" or "You can" are flagged because they are second person rather than imperative. It shows the bad form:

```markdown
You should start by reading the configuration file.
You need to validate the input.
You can use the grep tool to search.
```

and the corrected form:

```markdown
Start by reading the configuration file.
Validate the input before processing.
Use the grep tool to search for patterns.
```

The rewrite is preferred because it gives direct instructions in imperative form. Sofia searches her draft for "You" and recasts each sentence around its verb.